The same message can be tallied in different fields depending on how List User Activity in the Claude Enterprise Analytics API is called. In an unfiltered request, some project chat messages count in `chat_cowork_unified_metrics.sessions.message_count`, so the chat `message_count` can come out lower than in a request limited to a project. That behavior came with the fix set for November 24, 2026, covering November 20, 2026 (UTC) onward. More users, a later `last_activity_date`, and a higher `distinct_conversation_count` could also show up under the `project_id` filter.